To cut down on secrets, the build engineer at a board-game café's reservation app collapsed two environment files into one. Now the chatbot that answers guests has the organization's admin secret, and the script that lists team members has the chatbot's old key. Both jobs have stopped working.

Claude Platform keeps these credentials mostly apart. The Messages API, which sends prompts to Claude, does not work with an Admin API key (`sk-ant-admin...`), and it does not work with an OAuth token whose only scope is `org:admin`. Going the other way, the Admin API under `/v1/organizations/*` refuses an API key that is scoped to a single workspace. The lone exception is `GET /v1/organizations/me`, which a workspace-scoped key can call.

The fix is to separate the files again: the chatbot gets its workspace-scoped key back, and the member script gets the Admin API key.